To check whether a trading strategy is overfit, a Claude user can get an overfitting verdict based on Deflated Sharpe and PBO. That verdict is one of several stress tests offered by the same plugin, alongside walk-forward tests, parameter sweeps and multi-asset checks. All four belong to TextToQuant, the Claude marketplace plugin that backtests plain English strategies on real market data.